Picture a reviewer who refuses a `run_tests` call in a Claude Managed Agents (beta) session, and the tests execute anyway. That outcome is possible when the TypeScript application hands its custom tools to an older session tool runner (`client.beta.sessions.events.toolRunner`), since an outdated runner can execute a call despite the denial. The safeguard is a current dependency. Before relying on the runner, make sure the project uses the latest release of `@anthropic-ai/sdk`.